# Code review: test fixtures for the `ScheduleWakeup` tool

A teammate wrote sample inputs for Claude Code's `ScheduleWakeup` tool to test an app built on the TypeScript Agent SDK. The tool schedules a one-shot wake-up that fires a prompt after a delay, and it is what the self-paced `/loop` command runs on.

```typescript
type ScheduleWakeupInput = {
  delaySeconds?: number;
  reason?: string;
  prompt?: string;
  noop?: boolean;
  stop?: boolean;
};

const a: ScheduleWakeupInput = { delaySeconds: 300, prompt: "Check the build" };
const b: ScheduleWakeupInput = { delaySeconds: 10, reason: "Quick retry", prompt: "Check the build" };
const c: ScheduleWakeupInput = { noop: true };
const d: ScheduleWakeupInput = { stop: true };
```

**Fixture `a`.** This compiles because every field is marked optional, but it is incomplete. `delaySeconds`, `reason` and `prompt` must all be present unless `stop` is `true`. Please add a `reason`.

**Fixture `b`.** All three required fields are here, but no test should expect a ten-second wait. The runtime clamps `delaySeconds` into the range 60 to 3600, which raises 10 to 60. A value of 7200 would come down to 3600 in the same way.

**Fixture `c`.** This looks like an attempt to end the loop, and `noop` does not do that. Setting `noop` to `true` reports a wake-up where nothing changed. Because `stop` isn't `true` in this input, the delay, reason and prompt are still required.

**Fixture `d`.** Approved. With `stop: true`, the pending wakeup is cancelled and any self-paced `/loop` ends, and the other fields can be left out. Add a comment that `stop` needs Claude Code v2.1.202 or later.